**Why the Code tab's terminal can stop working after Windows 10 blue screens**

If the Code tab's terminal and `!` commands stop working in Claude Desktop on a Windows 10 computer after crashes, a blue screen workaround may be active. On some such computers, two blue screens within one hour carrying the stop code PAGE FAULT IN NONPAGED AREA make Claude launch differently for a 90-day period. The different launch may sidestep a known cause, though that isn't guaranteed. This behavior arrived on 2026-12-31 in v20.12914.0, the release that shipped with Claude Code 2.1.358.